**Stable features live on `client.messages`, right? So that's where I pass `diagnostics` in Python?**

Not for this one. Cache diagnostics, the Claude API feature that shows where two consecutive requests diverged when a prompt cache misses, has a stable status, but the Anthropic Python SDK exposes it through the beta namespace. Pass the `diagnostics` argument to `client.beta.messages.create(...)` for a normal call and to `client.beta.messages.stream(...)` for a streamed call.

```python
import anthropic

client = anthropic.Anthropic()

response = client.beta.messages.create(
    model="claude-opus-5-6",
    max_tokens=1024,
    cache_control={"type": "ephemeral"},
    messages=[{"role": "user", "content": "List the key risks in this plan."}],
    diagnostics={"previous_message_id": None},
)
```

The word `beta` in that path is where the Python methods sit. The feature's status is still stable.